**Strange one: I switched a running conversation from the 5-minute to the 1-hour cache, and `usage` on the next turn showed zero cache reads. Bug?**

That's expected. Anthropic tested it on October 21, 2026, on the Messages API with Claude Fable 5.1, Claude Opus 5.5, Claude Sonnet 5.5 and Claude Haiku 5.5. In conversations cached at 5 minutes, the first 1-hour request that added a turn read nothing and wrote the entire prompt at the 1-hour price, in 55 of 55 cases. It happens once: the following 1-hour request read everything (36 of 36).

One part escapes the rewrite. A system prompt that had been cached at 1 hour from the very first request was still read (12 of 12).